**How to prepare the `ant` CLI for EFS customer-owned storage on Google Cloud Storage**

These steps get the `ant` CLI ready to make Admin API requests for customer-owned storage, the Enterprise Frontier Safeguards (EFS, beta) feature that keeps Sealed Safety Data in a bucket that you own.

**1. Set the token and remove the API key.** Put your `org:admin` access token in `ANTHROPIC_AUTH_TOKEN`, then unset `ANTHROPIC_API_KEY`:

```bash
export ANTHROPIC_AUTH_TOKEN="<your org:admin access token>"
unset ANTHROPIC_API_KEY
```

The second line matters because the CLI sends the API key whenever both variables have values, and these requests call for the token.

**2. Run External Storage commands without extra headers.** An External Storage is Anthropic's record of your bucket. For requests on that record, `ant` supplies your credential, the `anthropic-version` header, and `anthropic-beta: efs-2026-10-01`.

**3. Add the beta by hand on workspace commands.** Attaching or detaching storage is a workspace request that sets `inference_data_privacy`. The CLI still sends the credential and the version header there, but it leaves out the EFS beta header. Add this to the command:

```bash
--beta efs-2026-10-01
```

**4. Read the output when a request is refused.** The CLI prints the response body in full. Find `error.details.error_code` in that output.

A script that both registers a bucket and attaches it to a workspace therefore has two kinds of `ant` commands: External Storage commands that need no `--beta` flag, and workspace commands setting `inference_data_privacy` that do.